**Is the advisor's `caching` field a boolean?**

*I guessed `"caching": true` for the advisor tool in the Claude API. Then I wondered whether I could ask for a 30-minute lifetime somehow.*

The field takes an object, and 30 minutes isn't among the choices. On the beta advisor tool, which lets the request's executor model consult a stronger advisor model, `caching` controls caching of the advisor's own prompt. It has the same shape as a cache breakpoint:

```json
{
  "type": "advisor_20260301",
  "name": "advisor",
  "model": "claude-opus-5-5",
  "caching": {"type": "ephemeral", "ttl": "5m"}
}
```

The `ttl` (time to live) accepts `"5m"` or `"1h"`, and `"5m"` is the default. For a lifetime beyond five minutes, set `"1h"`. Leaving out the whole `caching` field means that the advisor's prompt isn't cached.